Matching a piece of guidance to the call that produced it takes one identifier, such as `srvtoolu_abc123`. When an executor model successfully consults an advisor model through the Claude Messages API's beta advisor tool, the call appears first in the assistant's content and the answer second. The call is a `server_tool_use` block named `"advisor"` with that `id`; the answer is an `advisor_tool_result` block whose `tool_use_id` is identical and whose `content` holds the advice. With `claude-opus-5-6` advising:

```json
[
  {"type": "server_tool_use", "id": "srvtoolu_abc123", "name": "advisor", "input": {}},
  {"type": "advisor_tool_result", "tool_use_id": "srvtoolu_abc123",
   "content": {"type": "advisor_redacted_result", "encrypted_content": "EqQBCkYIBRgC..."}}
]
```